**Prerequisites for a Claude Code LLM gateway rollout**

The prerequisites for rolling out an LLM gateway for Claude Code are three items:

1. A gateway deployed on your infrastructure, serving HTTPS at the exact address developers will receive and configured to route Claude model names to your provider. An address that redirects to the gateway does not qualify.
2. A provider credential, which the gateway uses when it forwards requests upstream.
3. A way to deliver settings files to developer machines, such as MDM (mobile device management) or configuration management.